**Briefing: Anthropic's "Claude Tag on-call" webinar**

Anthropic scheduled a webinar titled "Claude Tag on-call: A new teammate in your incident channel" for Oct 15, 2026, running from 10:00 to 10:45 AM PT.

**The product.** Claude Tag is Claude in Slack as a teammate. It works inside a Slack channel, and people approve every action. The webinar chose incident response as the setting in which to show what that arrangement looks like.

**The format.** Anthropic's description laid the session out in three movements. It was to open on an incident in a Slack channel, then rewind to show how Claude handled each step, including what it read, where it followed the playbook and where it found its own path. The final part was a walkthrough of setup.

**Setup.** According to the description, Claude Tag is set up from settings, and the job can be done in one sitting. The stated aim of the walkthrough was that attendees could do the same on their own channel the next day. The agenda also listed what admins control as a topic, though the description itself does not spell those controls out.

**Learning goals.** The first item on the agenda was what Claude Tag is and how it works inside a Slack channel, and the last was how to set it up and what admins control.